**Q: I sized the output limit in my C# app to fit the longest reply I expect from Claude Sonnet 5.5. Is that enough?**

Not if the model thinks first. On Claude Sonnet 5.5, thinking counts toward the output limit, and it does so even when the thinking content isn't returned to you. A limit sized only for the visible reply leaves no allowance for it, so set the value with room for both thinking and the answer. The field is `max_tokens` in the Messages API, and its spelling varies by SDK: `MaxTokens` in C# and Go, `maxTokens` in Java and PHP. For agentic coding, set it to 128,000, the model's maximum, and stream the response.